**Glossary of certificate fields for MCP tunnels in Claude Enterprise**

These entries cover the fields that are named in the requirements for your own certificates on an MCP tunnel in Claude Enterprise. Each entry says whether the field belongs to the certificate authority (CA) or to the server certificate. Server entries matter only when you issue the server certificate.

**`AuthorityKeyIdentifier`** (server). It identifies the signer's key. It must be present and must match the `SubjectKeyIdentifier` of the CA that signed the certificate.

**`BasicConstraints`** (CA). It declares that the certificate is a CA. The required setting is `CA:TRUE`, with the extension marked critical.

**`ExtendedKeyUsage`** (server). It lists purposes for the certificate. A certificate may lack it, but one that has it must list `serverAuth`.

**`KeyUsage`** (CA). It lists what the key may do, and `keyCertSign` must be on that list.

**Signature** (both). The CA certificate and the server certificate each need SHA-256 or something stronger.

**Subject Alternative Name** (server). It holds the DNS names that the certificate covers. Supply either a name for each route's hostname or the wildcard `*.<your-tunnel-domain>`, which takes in every route.

**`SubjectKeyIdentifier`** (CA). It identifies the CA's own key and must be present. The `AuthorityKeyIdentifier` in a server certificate that you issue points to this value.

**Validity period** (both). This is the span of dates in which the certificate is valid, and both certificates must be inside theirs. The **Your own CA** certificate option adds a condition for the CA: more than 90 days must remain. That condition is one of the CA rows that apply to a single option, **Your own CA** or **Your own server certificate**.